Claude requests that keep succeeding shortly after you turn off your encryption key are expected behavior. A window of up to 1 hour can pass before the change applies, and in-flight requests might complete during it. Once the window ends, requests fail. This timing holds for two actions on a customer-managed encryption key (CMEK): disabling the key and removing Anthropic's access to it. Anthropic loses the ability to decrypt the protected data within about an hour of a disable.